**Q: Odd one: after a Claude Desktop update, our Macs became unmanaged while our Linux machines show a configuration error. Both only set the old extension keys. Why the difference?**

Claude Desktop v2.37337.1 (2026-10-13) removed `isDxtEnabled`, `isDxtSignatureRequired`, and `isDxtDirectoryEnabled`, and a configuration holding only those former names was then treated according to where it lives. A macOS profile or Windows user policy was no longer read as managed configuration, so the device became unmanaged. A Windows machine policy or Linux managed settings file was reported as a configuration error, and local settings stayed disabled. In both cases, set `isDesktopExtensionEnabled`, `isDesktopExtensionSignatureRequired`, and `isDesktopExtensionDirectoryEnabled` to the values that the old keys had.